**Where the cache breakpoint goes when a request ends in a one-turn reminder**

A harness that always puts its prompt-cache breakpoint on the last entry in `messages` needs an exception. If that last entry looks like the one below, move `cache_control` back to the preceding user turn:

```json
{"role": "system", "clear_at": "next_user_message", "content": "Keep this answer short."}
```

This is a turn-scoped system message, available in the Claude API through the beta `mid-conversation-system-clear-at-2026-08-21`. Such messages accept no cache marker, and `text` is the only content they can hold.